Two backend developers are talking past each other. Ivo says he read "the tasks proposal" for the Model Context Protocol (MCP) and that it dates from 2025. Priyanka insists the one she read is from 2026 and is labeled as an extension.

Both can be right, because tasks in MCP are the subject of two Specification Enhancement Proposals (SEPs), the primary mechanism for proposing major protocol changes. SEP-1686, "Tasks", is a Standards Track proposal created 2025-10-20. The later SEP-2663, "Tasks Extension", is an Extensions Track proposal created 2026-04-27. Both carry the status Final, meaning finalized with the reference implementation complete.

To settle it, they should cite proposals by number. Ivo's document is at `/seps/1686` on the MCP docs site and Priyanka's is at `/seps/2663`, each with its own technical specification and rationale.